**I've been running Claude Opus 4.1 through Amazon Bedrock, and Claude Code just started warning me about retirement. How long do I have?**

Claude Opus 4.1 retires on Bedrock on January 8, 2027. The warning you're seeing arrived in Claude Code 2.1.353, which added retirement warnings for that model.

The date is different on Vertex, where Claude Opus 4.1 was already retired on September 14, 2026. A team that uses both providers therefore faces one retirement that has passed and one that is still scheduled.

To move to another model, run the `/model` command in Claude Code and switch there:

```
/model
```